The Diagnostic Page Pattern is a JavaScript example in the probe-sdk skill of the Zoom plugin, a partner-built Claude plugin kept in Anthropic's knowledge-work-plugins repository on GitHub. That plugin helps with planning, building and debugging Zoom integrations. The example runs device checks with the Zoom Probe SDK. It imports the `Prober` class from the `@zoom/probesdk` package and creates a single instance at the top of the file:

```javascript
import { Prober } from "@zoom/probesdk";

const prober = new Prober();
```